`locals` and `use` work together in this Claude Approvals policy file. The local `payments_owner` names one set of people: a member of `acme/payments` who isn't among the pull request's known authors. The local `strict` names a whole verdict, and the rule copies it with `use`. A change under `services/payments/api/` takes two people, one of them a payments owner.

```yaml
# .claude/approvals.yml
version: 1
locals:
  payments_owner: { count: 1, from: [acme/payments, "!pr/authors"] }
  strict:
    verdict: { claude: comments, seats: [{ count: 2, from: humans }, "@payments_owner"] }
rules:
  - purpose: "The payments API takes two people, one of them a payments owner."
    paths: ["services/payments/api/**"]
    use: ["@strict"]
```